**How far down the history a hand fix must go**

From the named block to the end: that is the range to strip of `thinking` and `redacted_thinking` blocks when repairing a Claude API request yourself. Stop short, and the same 400 comes back pointing at the next invalid block. The range widens to the whole history if it contains `role: "system"` messages or two same-role messages in a row. Everything else stays, the request goes out again, and the removed blocks don't return later. This procedure resolves the preserved-thinking error on models like `claude-sonnet-5-6`, "The block is bound to a different conversation."